**Briefing for design reviewers: what stands behind a trade-study-report memo**

*Subject.* The trade-study-report skill, part of the Claude for Manufacturing plugin.

*The method it follows.* The skill defines a trade study as the formal way an engineering team chooses between design options. Criteria are chosen and weighted by importance, each option is scored against each criterion, a weighted total produces the ranking, and a memo defends the choice in review.

*Why it exists.* According to the skill, the expert work is the analysis, while the memo is assembly. After the simulations are done, an engineer spends a day or more collecting scores, writing out the reasoning, formatting a table and answering challenges such as "what if cost mattered more?" That assembly is the part the skill handles.

*The order of work.* Its quick start runs as follows:

1. Load the matrix of criteria, weights, options and scores, and check it.
2. Compute weighted totals and rank the options.
3. Run the sensitivity analysis.
4. Check constraint compliance separately.
5. Write the memo, covering the recommendation, the reasoning, what was ruled out and the risks.
6. Produce a scored comparison table that can be reviewed.

*What to look for.* The third item is never optional, since the skill instructs Claude to run it on every study. A reviewer should therefore find three things reported: the point at which the winner flips, the criterion the decision actually rests on, and any option that never wins under any plausible weighting. The skill's description gives the rationale: "a recommendation with no sensitivity check is a spreadsheet, not a decision."